A business student has a case study due on a public company. She needs the firm's basic numbers, its reported accounts, a set of comparable companies, what executives said on their last results call, and whether managers or lawmakers have been trading its shares.

Each item matches something that users can do with FMP, a financial market data plugin for Claude. According to its marketplace listing, users can look up company fundamentals, pull financial statements, screen stocks, read earnings transcripts, and track insider and congressional trades. The listing closes that set with "and more," so it is not exhaustive. Among the plugin's tools are `company`, `earningsTranscript` and `insiderTrades`.

Her first step is the "Add to Claude" link on the FMP page in the Claude marketplace on claude.com.